# Reference: reading Claude Code plugin dependency errors from a script

Claude Code can report plugin problems as JSON, which lets a script detect unmet dependencies. Run this in your shell:

```shell
claude plugin list --json
```

Each plugin with a problem has an `errors` field containing the messages and an `errorDetails` field giving a `type` for each. Two types cover missing, disabled and out-of-range dependencies.

## `dependency-unsatisfied`

Three situations share this type, so the message text is what tells them apart.

- **Not installed.** The message is `Dependency "<dep>" is not installed`.
- **Not installed, with a claude.ai copy present.** The same message also contains `"<name>@synced" is loaded from your claude.ai account but meets a marketplace dependency only for other claude.ai plugins`. The dependency names a marketplace, and the plugin declaring it doesn't load from claude.ai, so the same-named plugin from your claude.ai account doesn't satisfy it. Running `claude plugin install <dep>@<marketplace>` in your shell installs the marketplace copy, which then loads instead of the claude.ai one.
- **Disabled.** The message is `Dependency "<dep>" is disabled`. The dependency is installed but turned off, so enable it or uninstall the plugin that needs it.

## `dependency-version-unsatisfied`

This type goes with `Requires "<dep>" <range>, installed <version>`. The dependency is installed, but its version lies outside the range the plugin declared. A plugin that needs `formatter` in the `^2.0.0` range while 1.2.0 is installed would hit it. Either update the dependency to a version within the range or uninstall the plugin.